A marketplace ID that is missing from the results of `GET /v1/organizations/plugin_marketplaces` can still be valid: it may refer, for example, to a marketplace of Anthropic-published plugins, which the Claude Enterprise Plugins API does not list. The IDs for marketplaces, plugins and versions are otherwise identical in both places. Code that joins them should allow for such unlisted marketplaces when it processes plugin events from the Compliance API Activity Feed.